The CrowdStrike Falcon Fusion plugin for Claude is used by describing the Falcon Fusion workflow to be built. From that description, its marketplace listing says, Claude searches the action catalog for the right platform actions and resolves their IDs and parameters. Claude next authors the YAML with the correct trigger configuration and CEL expressions, validates it, imports it to the user's CID, and releases it for execution.